**I'm splitting my Go code into one-time setup and per-request logic. Which Claude Managed Agents settings land on which side?**

In Anthropic's minimal Go example, the split follows the two param structs.

The agent, described by `anthropic.BetaAgentNewParams`, carries the permission policy and the `web_fetch` and `web_search` switches. All of them sit inside the toolset in its `Tools` field. Agents are persistent, so that create call belongs in setup, and you store the returned ID.

The session, described by `anthropic.BetaSessionNewParams`, carries `EnvironmentID`, `Title` and `AsyncTools`, along with the `Agent` reference. Those values are supplied each time you call `client.Beta.Sessions.New`.

One exception exists: a session can override the agent's model, system prompt or tools for that session only, using the `agent_with_overrides` form of `agent`.